**Changing settings between one batch of tasks and the next**

Mei leads a small web team. In the morning she hands Claude Code a few hard debugging jobs, and later a run of simple cleanups that she wants handled with different settings. Her habit has been to quit the session list and reopen it with other flags.

Agent view, the research preview screen opened with `claude agents`, can handle this from its dispatch input, the box where a new task is described. Claude Code v2.1.299 let `/effort` and `/fast` typed there set the effort level and fast mode for the sessions dispatched next. The same release made `/model`, `/effort`, or `/fast` open a picker when typed with no value.

Before the cleanup batch, Mei types this in the dispatch input:

```
/effort
```

She chooses from the picker, then dispatches her tasks, which start at that effort level.